**Q: We have a Claude Tag bundle on our workspace and another on a channel, and both hold a credential for the same host. Which key does Claude actually use?**

Claude uses the credential from the narrowest scope: channel beats workspace, and workspace beats **Slack**, the scope covering every connected workspace and channel. In your setup, the channel's credential wins.

That order holds only for requests the credential covers. A credential can be limited to certain paths or HTTP methods on a host. If the channel's credential is limited that way, any other request to the host goes to the next credential that covers it, in the same order. Your workspace credential would therefore handle the requests it covers that fall outside the channel credential's limits.